Two platform teams disagree about when a workspace lost something it used to be allowed to do. Ravi, who administers the organization, has only old chat messages to reconstruct the change.

The Claude API's compliance activity feed (`GET /v1/compliance/activities`) has a pair of activity types for this. `org_capability_grant_added` records that a capability grant was added, and `org_capability_grant_removed` records that one was removed. The grant's target can be a workspace, a role, or a cloud account linked in the Verification Portal.

Each record carries three describing fields:

- `grant_type` is a string naming the type of capability grant.
- `principal_id` identifies the principal, meaning the workspace, role or cloud account that received or lost the grant.
- `principal_type` states which kind of principal that is.

Ravi filters `activity_types[]` to these types, picks the records whose `principal_id` matches the workspace, and reads `grant_type` to see what changed.